An engineer on a code review product is writing the on-call runbook. One entry is blank: a customer agrees to expanded permissions, the step that trades the authorization code for tokens gets a 5xx response, and the customer's reviews stop running.

The product uses Linked billing, the Claude API beta feature that bills requests to a customer's Claude organization through a connection to a user profile. After a 5xx failure on a code exchange for a change of scopes, the earlier connection might have ended, and customer-billed requests are refused until a new exchange succeeds. Recovery has two steps:

1. Send the customer to approve again with the new scopes, for example `billing:attribution offline_access`.
2. If that exchange returns `invalid_grant`, unlink the customer and have them link again.

The person who approves needs the Admin or Billing role in the customer's organization.